**`agent_toolset_20260401` in a listed thread**

`agent_toolset_20260401` is the `type` of the entry in the agent's `tools` array in the example response of List Session Threads, a beta Managed Agents endpoint of the Claude API. The entry has a `configs` array, empty in the example, and a `default_config` that sets `enabled` to true with a permission policy of type `always_ask`.

```json
{
  "configs": [],
  "default_config": {
    "enabled": true,
    "permission_policy": {
      "type": "always_ask"
    }
  },
  "type": "agent_toolset_20260401"
}
```